`POST /v1/organizations/plugins/{plugin_id}` chooses which version of a plugin members are served, which is how a Claude Enterprise organization rolls back or promotes through the Plugins API. The same path answers `GET` with the plugin's details and removes the plugin on `DELETE`. Without the ID, the path refers to the whole collection: `GET /v1/organizations/plugins` lists the organization's plugins, and `POST /v1/organizations/plugins` uploads a new one.